**Q: I always thought the sandbox dials MCP servers itself, so the MCP networking flag opens a route out of it. Is that how it works?**

No. Claude Managed Agents (beta) connects to MCP servers from Anthropic's servers. As a result, `allow_mcp_servers` (Java: `allowMcpServers`; PHP: `allowMCPServers`; C#: `AllowMcpServers`; Go: `AllowMCPServers`), a setting of `limited` cloud environments, opens no host to code in the sandbox.

The flag is off by default, and the recommendation is to leave it `false`. List the host of each MCP server you operate or trust in `allowed_hosts` instead. That list does affect the sandbox: every host in it, MCP server hosts included, is also open to code running there.